A JSON Web Token (JWT) that Claude Tag signs for an `oauth2_jwt_bearer` credential stays valid for 300 seconds unless you set the optional integer `jwt_lifetime_seconds`. Its `iss` and `aud` claims come from the required fields `issuer` and `audience`, while `sub` and `scope` come from the optional `subject` and `scope`. Signing needs an unencrypted PEM-format RSA key, supplied as the required secret `private_key`. The exchange goes to an HTTPS URL free of any IP address, username, query, or fragment, given in the required `token_endpoint`. All of these sit in `auth` in the beta Claude Tag API for Claude Enterprise organizations.